**Keys for reading and answering someone's comment on a Claude deck?**

Turn on comment mode first, from the "Comment" button in the artifact panel's header, because comment markers are present only in that mode. Then, on a Claude Slides deck or a Claude Design design:

1. Tab to the comment's marker.
2. Press Return or Space (Enter or Space on Windows) to open it. Focus goes to the reply field.
3. Type your answer and press Return (Enter) to send it. Cmd+Return (Ctrl+Enter) also works.
4. Press Escape to close the comment, which brings focus back to the marker.
5. Press Escape once more to exit comment mode.